At a materials company, the marketing studio works in Claude Design and the laboratory works in Claude Science. The administrator who supports both teams emails each manager for usage estimates every month.

One request to the Claude API's List User Activity endpoint (`GET /v1/organizations/analytics/users`) covers both products, because each user's row has a separate object for each. In the example response, `design_metrics` (Claude Design) contains `distinct_projects_created_count`, `distinct_projects_used_count`, `distinct_session_count` and `message_count`. The `science_metrics` object (Claude Science) contains `delegation_count`, `distinct_session_count`, `message_count`, `remote_compute_job_count` and `skills_used_count`.

Both objects include `distinct_session_count` and `message_count`, so those two fields give him matching columns for the studio and the lab. Project counts appear in the Design object, while delegation, remote compute job and skill counts appear in the Science object. He needs a Claude Enterprise plan and an API key with the `read:analytics` scope.